Skiers ask a resort-conditions bot which lifts are open right now, and its developer wants Claude's page retrieval to be able to skip cached copies. Her requests currently declare `web_fetch_20250910`.

The web fetch server tool on the Claude API gained a cache-bypass option in `web_fetch_20260309`, so that is the version to look at. The four versions, none requiring a beta header, are:

- `web_fetch_20250910`
- `web_fetch_20260209`, which adds dynamic content filtering
- `web_fetch_20260309`, which adds the cache-bypass option
- `web_fetch_20260318`, which adds response-inclusion control

She changes the `type` in the `tools` array after checking that her model supports the new version, since support varies by version. Her other bot, which reads trail descriptions that rarely change, can stay on `web_fetch_20250910`. The versions are capability-keyed, so new and old are both current.